Sticky notes cover the monitor of a developer at a solar-panel installer: who uses Claude, which projects exist, what happened yesterday. She has been answering each question by asking around and wants code to do it.

The Compliance API fits. It is built for compliance, audit, and governance work, and it gives programmatic access to an organization's Claude activity, chats, files, projects, sessions in Claude apps, and users. Its endpoints live under `/v1/compliance/*`.

How many of her notes it can answer depends on the credential, whose type and scopes determine its reach. Any key with `read:compliance_activities` reads the Activity Feed, which covers yesterday's events. The user directory and the project data need a Compliance Access Key with the relevant scope, and both are available for Claude Enterprise organizations.